A mobile designer for a ticketing app wants tappable follow-up buttons under each assistant reply, and she is considering adding a buttons field to her custom seating card.

The commerce-agents contract (anthropics/commerce-agents) keeps them out of such cards. These buttons are suggestion chips, and `present_suggestions` is the one tool that carries a turn's chips, up to four. No other payload, built-in or extension, carries chips. The model calls `present_suggestions` in the same round as the turn's last component, or on its own when the turn has no component. When the user taps a chip, it is sent as the next user message.

One rule applies on the merchant side: under host approval, the merchant prompt says no chip approves or applies. Her seating card stays chip-free, and the buttons come from the separate tool call.